**How to ask Claude Tag for deal or account state**

Claude Tag pulls deal and account state on request in a channel that has the CRM connected. Post the question to @Claude in the account's channel, and do so each time a question about that account or one of its deals comes up. The request should name the information wanted. Recent activity, open items and where the deal stands are all examples of things to specify.